The **Finish setup** button shows beside a Google Cloud bucket that was registered through the Admin API for Enterprise Frontier Safeguards (beta) customer-owned storage. Find it on the Claude Console's Data retention page with **Organization** selected, while in the Anthropic organization that registered the bucket. After clicking it, select **Terraform**, type in the Google Cloud project's ID, and save `customer-bucket-setup-gcs.tf` in an empty folder. The dialog displays the two `terraform` commands with your own values as well.